# Questions about `$.model.fork` and `$.model.complete` in Claude Code mods

**Can a mod ask a model something by itself?**
Yes. Through the `$.model` namespace of the JavaScript mods API, a mod sends its own requests for small tasks, text classification and summarization among them.

**Which method sees what the user and Claude have discussed?**
`$.model.fork({ prompt })` does. It sends the conversation up to now and adds `prompt` as a closing user message. `$.model.complete` sends the mod's prompt on its own.

**Which model answers a fork?**
The session's model answers it, under the session's system prompt.

**Does a fork know the project's CLAUDE.md?**
CLAUDE.md and other project context are included, matching the conversation's last request.

**Can a fork use Claude's tools?**
No. The tools are part of the request, yet the model isn't able to call them.

**Is the conversation processed afresh on each fork?**
Mostly not, while the conversation remains cached. Because a fork repeats the conversation's last request, the Claude API supplies the bulk of it from the prompt cache.

**How does a mod pick its own model and instructions?**
It calls `$.model.complete` with `model` and `prompt`, plus `system` if it wants to set a role or an output format:

```javascript
on('command.run', { command: 'summarize' }, async ($, e) => {
  const r = await $.model.complete({
    model: 'haiku',
    system: 'Summarize the text in one sentence.',
    prompt: e.args,
  })
  return { text: r.isAnswered ? r.text.trim() : 'No answer' }
})
```

This hook handles a registered `/summarize` command, and `e.args` is the text typed after it. `prompt` becomes the user message and `system` becomes the system prompt. The call also takes options such as `maxTokens`, `timeoutMs` and `effort`.